**`limit` and `page` on List User Activity**

`limit` and `page` control pagination on `GET /v1/organizations/analytics/users`, the Claude API's beta List User Activity endpoint for Claude Enterprise organizations (`read:analytics` scope required). `limit` sets the number of results per page, from 1 to 1000, with a default of 100. `page` takes an opaque cursor copied from the `next_page` field of a previous response. Responses grouped with `group_by[]` paginate in the same way as ungrouped ones.

```http
GET /v1/organizations/analytics/users?date=2026-03-02&limit=500
```